The lbo-model skill in Anthropic's anthropics/financial-services repository limits cell fills in an LBO (Leveraged Buyout) model to three blues, one grey and white. Claude is told not to introduce greens, yellows, reds or multiple accents; if the template uses its own colors, the template is followed instead. Fills are a separate system from the blue, black, purple and green font colors that distinguish inputs, formulas and links, and the two work together. For input cells, the blue font is the signal and the fill is secondary.